Whether a cash outflow is entered as a positive or a negative number is a matter of sign convention, and mistakes of this kind turn up extremely often in financial spreadsheet models. That observation is made by audit-xls, the skill that guides Claude through spreadsheet audits in the earnings-reviewer agent plugin of Anthropic's anthropics/financial-services repository on GitHub.